**Which numbers to trust in early Agent Skill evals**

With only 2-3 test cases, each run a single time, the figures to watch in an Agent Skill eval are the raw pass counts and the delta between the with-skill and without-skill configurations. Statistical measures start to help later, after you add test cases and repeat every eval several times. The value that depends on those repeated runs is standard deviation, stored as `stddev` in the iteration's `benchmark.json` summary file.